**Q: My understanding is that a human still signs off on every grade in Prosper Global's feedback process. Do I have that right?**

You do. In CARM, Prosper Global's Community Accountability Reporting Mechanism, a trained staff member always reviews Claude's output against the original report and either confirms or adjusts the proposed severity grade. Nayid Orozco, the organization's AI Solutions and Delivery Manager, described the division of work there: "Claude never makes the final call." He said Claude speeds up translation, tagging, and a first-pass grade, while the staff member owns the decision. His reasoning was about trust: "Communities can trust the process because accountability still rests with a person, not a model."